**Q: Two Claude Code sessions, same repo. How do I keep them from clobbering each other's files?**

Give each task its own git worktree. A worktree is a separate checkout on its own branch, and that separation stops sessions colliding on files. Anthropic's AI-native SDLC playbook (August 21, 2026) shows the pattern with two terminals. In the first:

```
claude --worktree feature-auth
```

In the second:

```
claude --worktree fix-rate-limit
```

Each command is for one parallel task, so the authentication feature and the rate-limit fix proceed in separate checkouts on separate branches. The playbook pairs this with advice on choosing tasks: parallel work should touch different files, and tasks that share files belong in one session, run one after another.